For a Zoom App's session cookie to work inside Zoom's embedded browser, it has to be sent with `SameSite=None`, according to the quick start in the partner-built Zoom plugin for Claude. The example Express server meets this with three cookie options that also mark the cookie secure and keep it for 24 hours:

```javascript
maxAge: 24 * 60 * 60 * 1000,
sameSite: 'none',
secure: true
```

These options are passed to `cookieSession()`, from the cookie-session package, in the `server.js` file of the Hello World Zoom App.